**Design note: an environment panel for an app built on the TypeScript Agent SDK**

The panel shows who is signed in, which backend is in use and how each MCP (Model Context Protocol) server is configured. Several TypeScript Agent SDK types shape the design.

**Account row.** `AccountInfo` describes the authenticated user through six string fields, all optional: `email`, `organization`, `subscriptionType`, `tokenSource`, `apiKeySource` and `apiProvider`. Since any of them can be missing, each label needs a fallback. `apiProvider` names the API backend, with values such as `"firstParty"` or `"bedrock"`.

```typescript
function accountLabel(a: AccountInfo): string {
  return `${a.email ?? "no email"} (${a.apiProvider ?? "backend not reported"})`;
}
```

**Backend per model.** `ModelUsage`, the per-model statistics type in result messages, has its own optional `provider` field from Claude Code v2.1.218 onward. It identifies the backend that served that particular model, for example `firstParty`, `bedrock`, `vertex`, `foundry`, `anthropicAws`, `mantle` or `gateway`. The panel prints this value next to each model row.

**Server rows.** The configuration that `mcpServerStatus()` reports for a server has the type `McpServerStatusConfig`, found in the optional `config` field of `McpServerStatus`. It is a union covering every MCP transport type, so the renderer handles five cases: `McpStdioServerConfig`, `McpSSEServerConfig`, `McpHttpServerConfig`, `McpSdkServerConfig` and `McpClaudeAIProxyServerConfig`.

**Scope labels.** `ConfigScope` has exactly three values, `"local"`, `"user"` and `"project"`. It is too narrow for a server's `source` field (Agent SDK v0.3.274 or later), which is an open set of strings that also includes `sdk`, `plugin`, `dynamic` and `managed`. The panel keeps `source` typed as a string.